**What a user-picked template looks like on screen**

A product designer, Amara, is sketching the chat window of a recipe-planning app that connects to Model Context Protocol (MCP) servers. The engineers say a server will offer ready-made templates such as a weekly meal plan, and she needs to know how a person would reach them.

Those templates are MCP Prompts, the user-controlled server primitive. A primitive is a building block that a server provides for adding context to language models. The MCP specification version 2026-07-28 gives two examples of Prompts: slash commands and menu options.

Both examples suit the definition, since Prompts are interactive templates invoked by user choice, and typing a command or picking a menu entry is such a choice. Amara draws two mockups, one where the cook types a slash command for the meal plan and one where it appears as a menu option.